# Questions and Answers: Rolling Out Claude at Cox Communications

These answers report what Cox Communications president Mark Greatrex and Head of AI Eric Pace said in an Anthropic Q&A dated June 25, 2026.

**What stands in the way of 15,000 colleagues adopting AI?**
Pace named two barriers, literacy first and leadership support second. Leaders have to discuss AI, use it themselves, and show publicly that it amplifies people's work instead of taking jobs. Without that, he said, a company will not see the adoption it needs.

**Did values influence the choice of AI partner?**
Greatrex said he has grown much more discerning about the values of the large language model partners Cox works with. The question he asks of the candidates is who will shape and steer a path to the responsible use of AI, and for him Anthropic comes to the fore. That matters, he said, because Cox is a family-owned business focused on doing good.

**Which Claude product did employees receive first?**
Claude Code. Its enterprise rollout came before anyone at Cox was given access to Chat or Cowork. According to Pace, employees who had been building agents on other platforms rebuilt those workflows in Claude Code.

**How does Cox keep track of what employees build?**
All calls are proxied through the company's gateway, which Pace said gives Cox visibility into everything users are doing. Employees receive guardrails and are free to build as long as they stay within them.

**What about employees who do not work in an IDE?**
Pace's advice depends on comfort with an integrated development environment: those who are comfortable in one should choose Claude Code, and for the rest, "Cowork will get you there."